**Q: My Agent SDK store sees keys with `subpath` values like `subagents/agent-…`. Should I parse out the agent ID and build my schema around it?**

Avoid parsing it. In the Claude Agent SDK, a `SessionKey` addresses one transcript in a `SessionStore`, and its `subpath` field should be handled as an opaque key suffix. The value follows the on-disk layout of the transcript files, which is why a subagent's transcript arrives with something like `subagents/agent-<id>`. Store the string as given, as part of the key alongside the project key and session ID. The distinction your adapter does need is whether the field is present: when `subpath` is undefined, the key refers to the session's main transcript. The field has the name `subpath` in both TypeScript and Python.